**Question:** Curious about the mechanics. When Claude uses adaptive thinking, what is it actually judging? Is it random?

**Answer:** It weighs two things about the request: how complex the input is, and whether reasoning would make the answer better. A factual question may therefore get no thinking block, while a problem with several steps gets a long one.

One test at the default effort shows the gap:

| Prompt | Thinking tokens |
| --- | --- |
| Question about a capital city | 0–6 |
| Pricing problem with two options | 90–163 |

Those figures come from a single test, so your own prompts will produce their own counts. The `thinking_tokens` value in the response's usage tells you how much Claude thought.